**Q: A colleague and I both added the same block rule to a Claude Tag Bundle. Hers went through, mine got a 409. Should I tweak mine until it's accepted?**

There is no need. If the code is `domain_already_exists`, the Bundle already has a domain entry with the same `match` and `action` as yours, and that entry has the same effect as the one you tried to add. Use it instead of creating another. Its ID is in `error.details.domain_id` if you want to store a reference.

This advice covers add requests only. When an update is refused with the same code, the entry that you tried to update keeps allowing or blocking what it did before. The Claude Tag API is in beta, for Claude Enterprise organizations only.